An engineering manager hears from a developer that Claude declined a request in Claude Code, yet the team's failure alert stayed silent. The alert counts only `claude_code.api_error` events from the OpenTelemetry export, and the manager wonders whether an event was lost.

Nothing went missing. A refusal is an API response that returns `stop_reason: "refusal"`, and it arrives on a successful response stream, not as an HTTP error. For that reason Claude Code doesn't fire `api_error` for it. It logs a separate event, `claude_code.api_refusal`, whose `event.name` is `"api_refusal"`.

To see declined requests, the manager adds a second query or alert on `claude_code.api_refusal` beside the existing one. Both are events, so they reach the backend when telemetry is on (`CLAUDE_CODE_ENABLE_TELEMETRY=1`) and a logs exporter such as `OTEL_LOGS_EXPORTER=otlp` is configured.